A Claude Managed Agents session, served by the `/v1/sessions` endpoint, is a stateful resource. Claude calls its built-in tools, such as `bash` or `edit`, within the session, and the session's transcript persists until you delete it. This persistence is stated together with the beta product's zero data retention (ZDR) status: not eligible, except for self-hosted Managed Agents under Legacy ZDR.